Carlos coordinates several Claude Code agents on a large migration. He wants his own automation to react at two moments: when one of the agents on the team has gone quiet, and when a piece of work is done. So far he has watched the terminal and triggered things by hand.

Hooks, which run a user's own logic when an event occurs in Claude Code, gained two events for this in version 2.1.33 (February 6, 2026). The release added `TeammateIdle` and `TaskCompleted` for multi-agent workflows. Carlos attaches one hook to `TeammateIdle` for the idle teammate and another to `TaskCompleted` for the finished task. Agent teams themselves had arrived in 2.1.32 (February 5, 2026) as a research preview, described as token-intensive and requiring `CLAUDE_CODE_EXPERIMENTAL_AGENT_TEAMS=1`.